During code review of a music-production assistant on Claude Mythos 5.2, one engineer objects to a line that grows the tool list when a user installs a mastering plugin. The team's rule is that nothing already sent may change, and this line seems to violate it.

The rule comes from preserved thinking on the Claude API: each `thinking` block's `signature` is compared against the `system` prompt, `tools` and messages that preceded it. The line is still safe, provided that the new entry carries `defer_loading: true`. A deferred tool that nothing has referenced yet is outside the compared prefix, so appending it leaves earlier thinking valid.

The tool is then announced with a `tool_addition` block in an appended `role: "system"` message, under beta `mid-conversation-tool-changes-2026-07-01`. The objection would be correct for a regular, non-deferred tool, which must never be appended mid-conversation.